**Pinned to an older Claude model and adding Portuguese**

*Our service still runs on `claude-sonnet-4-6`. Product wants Portuguese next quarter. Do we have to upgrade to a newer or larger model first to get other languages?*

An upgrade isn't required to get the feature. Multilingual support comes with every Claude model and isn't reserved for one generation or tier. `claude-sonnet-4-6` supports it, as do models such as `claude-haiku-4-5-20251001`, `claude-opus-5-6` and `claude-fable-5-2`.

Availability and quality are separate questions, though. Anthropic's Global-MMLU language scores cover Claude Fable 5.2, Claude Opus 5.6, Claude Sonnet 5.6 and Claude Haiku 5.5, and performance varies by language. Run Portuguese tests on Claude Sonnet 4.6 with your own use case before launch.